The Lawve AI plugin, which lets users browse a curated library of legal AI skills from inside Claude, provides two tools. Its Claude marketplace listing names them as follows:

- `lawvable_search_skills`
- `lawvable_get_skill_manifest`

Both identifiers begin with the prefix `lawvable_`, which is spelled differently from the plugin's own name, Lawve AI.